Linked billing, the beta feature that lets a product built on the Claude API bill usage to a customer's Claude Platform organization, comes with a warning about who should use it. Anthropic's November 17, 2026 announcement states: "Customers who need HIPAA, FERPA, or customer-managed key coverage shouldn't link." Linked requests run in the product's organization, where the product's data retention and encryption keys apply.